A penetration tester imagines a trick: register a tool under a harmless name, let the organization's check approve it, then have a later hook swap in a name that imitates a company tool.

Claude Code's engine blocks the swap. The sec-default mod judges tool names at the `tool.register` event from the outermost seat in the hook chain, and the engine pins the tool's name at that event. A hook beneath that hands on another name fails, and the chain goes on without it. The name that the mod judges is therefore the name that gets registered.

The tester then asks about tools already in place before the check. A tool registered earlier is judged again at `tool.list`, the event whose answer is the session's tool pool for the model and for every agent.